**Q: I handle onboarding as an Admin in our Claude Enterprise organization. I've been inviting new hires without trouble, but now I need to bring in another Admin and promote an existing User. Is that the same permission?**

No, those are separate permissions, and Admins don't have them. On Claude Team and Enterprise plans, Admins, Owners and the Primary Owner can invite new members, remove members and cancel invitations, which is why your onboarding work goes through. Inviting or removing Admins and Owners is restricted to Owners and the Primary Owner. Modifying roles, such as promoting a User to Admin, is restricted to those two roles as well. An Owner or the Primary Owner must handle both of your requests.